**Q: I assumed Anthropic's pitch-deck skill uses a plain round bullet for every list on a slide. Is that how it works?**

No. The pitch-deck skill in Anthropic's financial-services repository, which populates investment banking pitch deck templates, chooses the symbol by context. A ✓ marks included or positive items, such as things within scope or features that are present. An × marks excluded or negative items, meaning things outside scope or features that are absent. The round • is for neutral lists: general enumeration and commentary. Numbers (1. 2. 3.) are used for process steps and rankings, and a dash (–) marks sub-bullets, the secondary points under a main bullet.